Aiko is writing a nightly export that should capture every job in an environment. Her first attempt tried page numbers like 2 and 3, as she does with other services, and she is unsure how to reach the later results.

The beta List Work Items endpoint of the Claude API, `GET /v1/environments/{environment_id}/work`, uses cursor-based pagination. Each response includes `next_page`, a string or null. The string is an opaque cursor, meaning a value to hand back unchanged without building or interpreting it. Aiko takes it from the previous response and sends it as the optional `page` query parameter to fetch the next page of results:

```bash
curl "https://api.anthropic.com/v1/environments/$ENVIRONMENT_ID/work?page=$NEXT_PAGE" \
    -H 'anthropic-version: 2026-10-21' \
    -H 'anthropic-beta: managed-agents-2026-04-01' \
    -H "Authorization: Bearer $ENVIRONMENT_KEY"
```

Her first request leaves `page` out, and her loop repeats while `next_page` holds a string. The bearer token is the environment key, since a Claude API key is rejected.